An Owner on a Team plan, Grace, wants to halt Claude's coordination of new work across the company while budgets are reviewed, without taking away what people have already built.

She can turn off Projects, the public beta where Claude runs a thread per task. On Team or Enterprise, she goes to **Organization settings > Projects** (claude.ai/admin-settings/projects) and switches off **Project coordinator**. Members can still open, read, pause, archive, and delete their projects. They can't send messages or start threads, and where the message box was they see a notice such as "Project coordinator is off for your organization. Ask your admin to turn it on." Threads that are already running aren't interrupted by the switch.